**When Claude refuses to bill one of our customers, we'd rather eat the cost than show them an error. Can I just retry with their token and have it land on our bill?**

You can pay for it, but not with their token. In the Claude API linked billing beta, send the request again with `bill_to: "self"` in `billing_policy`, and authenticate as your operator service account, the service account chosen for your OAuth app. Don't use a customer's access token for this resend. Requests that send `billing_policy` need the beta header `user-profiles-billing-2026-10-01`.

One restriction applies: if Anthropic has limited your organization to billing customers, it can't pay for requests itself, so this fallback isn't available to you.